A robotics startup's Python onboarding service must bring a new engineer into the company's Claude organization, place them in a team, and store a record for a status page. The developer needs the call and the fields that come back.

The Claude Enterprise Admin API handles this through the Python SDK:

```python
client = anthropic.Anthropic()

invite = client.organization.invites.create(
    email="newhire@example.com",
    role="managed",
    rbac_group_ids=["rbac_group_01UvWxYzAbCdEfGhIjKlMn"],
)
```

This request needs an Enterprise Admin API key with the `write:members` and `write:rbac_groups` scopes. The returned invite has this shape:

```json
{
  "type": "invite",
  "id": "invite_01QrStUvWxYzAbCdEfGhIj",
  "email": "newhire@example.com",
  "role": "managed",
  "invited_at": "2026-07-06T16:20:11Z",
  "expires_at": "2026-07-27T16:20:11Z",
  "accepted_at": null,
  "status": "pending",
  "rbac_group_ids": ["rbac_group_01UvWxYzAbCdEfGhIjKlMn"]
}
```

The `id` starts with `invite_` and is the value to store for later lookups. `accepted_at` is null while the invite is pending. The status page can display `status` and `expires_at` directly.